**Q: How many versions of an ad does the ad-manager skill write, and how do they differ?**

Three per ad slot. The ad-manager skill in Anthropic's Small Business plugin tells Claude to draft three variants, have each one test a single thing, and state what that thing is.

- Variant A tests the offer, meaning what the ad promises.
- Variant B tests the angle, meaning the reason to care, usually a different pain.
- Variant C tests the format, such as a question versus a statement, or short versus specific.

In the skill's worked example for an AC tune-up campaign, A leads with the USD 89 price, B plays on fear of a July breakdown, and C asks "When Did You Last Have The AC Looked At?"